**My debug log has `classifier_request_started`, but `model=` isn't the model I configured. How do I find out why?**

The same log explains it. That line records which model Claude Code's auto mode classifier used to review an action, and a mismatch means the model in `CLAUDE_CODE_AUTO_MODE_MODEL` wasn't used. Search the log for this text:

```text
ignoring CLAUDE_CODE_AUTO_MODE_MODEL
```

That entry gives the reason along with any step you should take. To produce the log again, start Claude Code with `claude --permission-mode auto --debug-file classifier-debug.log` and have Claude run `curl https://example.com`. Choosing the classifier through this variable requires Claude Code v2.1.302 or later.